Anthropic's Legal plugin is the example given for Level 4 in Anthropic's Claude Cowork maturity model, the level at which every department runs its own curated, admin-provisioned bundle. The plugin covers three kinds of work: intake triage, regulatory monitoring and exec updates. According to Anthropic, these are encoded once and shared with the whole team.